**What `claude-opus-4-6` may consult**

When `claude-opus-4-6` is the executor, the model that generates most of the tokens, the Claude API's advisor tool (beta) lets it consult one of these advisors through the tool definition's `model` field: `claude-mythos-5-2`, `claude-fable-5-2`, `claude-mythos-5-1`, `claude-fable-5-1`, `claude-mythos-5`, `claude-fable-5`, `claude-opus-5-6`, `claude-sonnet-5-6`, `claude-opus-5-5`, `claude-opus-5`, `claude-opus-4-8`, `claude-opus-4-7`, `claude-opus-4-6`, `claude-sonnet-5-5`, `claude-sonnet-5` or `claude-haiku-5-5`. Choosing `claude-sonnet-4-6` as its advisor is an invalid pairing, answered with `400 invalid_request_error`.